**We'd like users to see what the agent is up to between calls, but we don't want reasoning on screen. Should we just display the thinking and trim it?**

Progress updates are the feature for that. They fit a product that needs a status line for users between Claude's tool calls with no reasoning shown.

Interleaved thinking does a different job. It is the reasoning that a supported model, such as Claude Opus 5.6, can do after a tool returns and before its next call or answer. Requesting `"display": "summarized"` in the Messages API `thinking` parameter lets you read that reasoning in thinking blocks, which puts in front of users exactly the content you want to keep off the screen.